**When a score near 0 means a strong match**

A number near 0 can indicate that two embeddings are highly similar, with bigger numbers indicating a weaker match. That reading is the opposite of cosine similarity, where 0 means unrelated and 1 means very similar, so anyone building retrieval-augmented generation (RAG) with Claude should check which measure is in use. The lower-is-closer number comes from subtracting the cosine similarity from 1. Vector database documentation frequently uses it under the name cosine distance.